**Anthropic's AI for Science Program: purpose, audience and award**

Anthropic runs the AI for Science Program to support scientific work with free API credits, meaning credit applied to an account to pay for calls to Claude models through the API. The recipients are researchers in academia and at nonprofit organizations whose projects are high-impact and fall within topics that Anthropic considers high priority. Biology and the life sciences are the particular focus.

That focus is an emphasis rather than a boundary. The program supports research in biology and life sciences, chemistry, medicine and healthcare, environmental science, physics, computer science and earth sciences, along with other fields that have potential for significant scientific impact. Anthropic has a special interest in projects where Claude can assist with understanding complex biological systems, speeding up drug discovery, analyzing genetic data and other life sciences applications. A physicist or an earth scientist can therefore apply, while a genetics lab works in an area that Anthropic singles out.

Institutional affiliation matters. The program is designed for researchers attached to a research institution, and the evaluation weighs two kinds of credentials: the team's standing in its own subject area and its credentials in AI. A proposal from a chemistry group is read for evidence of both.

A successful application leads to an award of up to $20,000 in API credits, which Anthropic applies to the applicant's account for a 6-month period. The figure is a ceiling, so a team planning its work around the AI for Science Program should not assume that it will receive the full amount.